A beekeeping cooperative's part-time developer has an idea for an agent that summarizes hive inspection notes, and she would sooner be asked questions than study settings for a week. Claude Managed Agents, the hosted product in which Anthropic runs the agent loop, has a guided interview for this. She starts it by typing the subcommand with nothing after it:

```
/claude-api managed-agents-onboard
```

The interview opens with one prompt asking what the agent should do and what kicks it off. It then proceeds in three moves: the agent, the environment it runs in (its sandbox), and a live test session, which is one real run. She ends with a runnable session. The bare form matters: a URL after the subcommand makes that page replace the interview, and a quickstart name such as `deep-researcher` follows a ready-made template.